Consider a parent organization that requires SSO and wants `user_logged_out` and other activities that belong to a member's account recorded for a second email domain in the Compliance API Activity Feed. Recording needs that domain verified, but verification also extends the SSO requirement to the domain for the same products. Non-members with an address there are bound by it as well, and a person absent from the identity provider is unable to sign in. The procedure is the **Verify your domain(s)** step of the Set up single sign-on (SSO) guide.